During live auctions, an art marketplace's bidding assistant needs to answer before the lot closes. It runs Claude Opus 5.5 on self-hosted Claude Managed Agents with the `foundry` provider, where fast mode comes as its own model. Setup takes three steps.

First, deploy the `claude-opus-5-5-fast` model in Microsoft Foundry, using exactly that name. Second, add its ID to the server's YAML settings file and apply the change:

```yaml
models:
  settings:
    claude-opus-5-5-fast: {}
```

Third, set the model of each agent that should be fast to `claude-opus-5-5-fast`, leaving out `speed` (`Speed` in C# and Go). The field isn't needed, since every request to this model runs in fast mode. Those requests cost more than the standard price. The standard `claude-opus-5-5` entry should not get `fast_supported`, because every turn would then fail for agents that request fast mode.